**"Opt-in or opt-out?"**

*Quick one. If I add the built-in toolset to a Claude Managed Agents agent with no extra settings, does it start empty or full?*

Full. The toolset is opt-out: once the agent configuration includes it, every tool in it is enabled by default. You add it at agent creation with this entry in `tools`:

```json
{ "type": "agent_toolset_20260401" }
```

That entry turns on `bash`, `read`, `write`, `edit`, `glob`, `grep`, `web_fetch` and `web_search`. Platform matters for the last two: on Amazon Bedrock, web fetch and web search are not available. To trim the set, add a `configs` array with `enabled: false` for tools you don't want. Claude Managed Agents is in beta and uses the header `managed-agents-2026-04-01`.